With async tools, the Claude API's optional feature for slow custom tools, one call can be answered by more than one `tool_result` block. The grouping rule for parallel tool use, which says that the results for an assistant turn travel together in one user message, covers only the first `tool_result` block of each call. Any later blocks from a call that is still running are sent in later messages.